**Q: We offer Claude to our customers, and we also have an Anthropic account team. For Claude Opus 5.6 under Legacy ZDR, can we follow whichever rule is easier?**

You don't get to pick. The cases for using Claude Opus 5.6 under Legacy ZDR (legacy zero data retention) are ordered, and the first one that describes you applies:

1. You run a platform that offers Claude to your own customers.
2. You use Claude through a cloud provider.
3. You have an Anthropic account team.
4. You have no account team.

You match case 1, so the platform rules govern. None of these cases applies to requests that use Enterprise Frontier Safeguards (EFS) or to apps that use App Attest. Your eligibility also might not extend to requests made under the Cyber Verification Program.